The Slack admin at an architecture firm happens to be in a project channel that includes outside contractors as guests. She decides to link the workspace to Claude from there and sends `@Claude connect`. The reply talks about guests and contains no code.

The channel she picked is the obstacle. During Claude Tag setup, `@Claude connect` returns the pairing code that links a Slack workspace to a Claude organization. Sometimes it returns a message about guests, or about the channel being shared across workspaces, in place of the code.

In either case, send the command again from a channel that meets both conditions: it has no guests, and it belongs to a single workspace. She switches to an internal staff channel with no guests that isn't shared with another workspace, and sends `@Claude connect` there to get the code.